The fast decision tree in the Meeting SDK iOS 5-Minute Preflight Runbook, part of the partner-built Zoom plugin for Claude, maps symptoms to likely causes. Its first branch covers 401 or signature errors. For these, the runbook points to three suspects: the claims in the backend signature, time skew, or a mismatch in the app credentials. The signature in question is the backend-generated Meeting SDK signature/JWT.